Airline maintenance planners want three things for each background worker reading defect reports: a transcript view, a box for typing corrections, and a stop button. The developer needs to know which of these can be built.

The workers are threads of a workflow run in Claude Managed Agents (beta), the background job that dynamic workflows start for work with many pieces. The server creates them as the workflow needs them, and their `type` is the ordinary `session_thread`. The transcript view works, because a client can list, read and stream each one like any child thread.

The correction box and the per-worker stop button don't work: a run's thread accepts no input from the client and can't be interrupted by its ID. To halt the workers, the app asks the agent to stop the run. The planners may see many workers, since run threads don't count toward the 25-child-thread limit.